A wealth adviser who requested a results report on a consumer brand wants the verdict in the message itself, before opening any attachment. The earnings-analysis skill in Anthropic's anthropics/financial-services repository provides a summary template for delivering a finished report. It begins:

```
[Company] Q[X] [Year] Earnings Update Complete

Results: [BEAT / INLINE / MISS]
- Revenue: $X.XB ([beat/missed] by $XXM or X%)
- EPS: $X.XX ([beat/missed] by $X.XX)
```

Three key takeaways follow. Next come updated fiscal-year estimates for revenue and earnings per share (EPS), each with its prior value and percentage change. The rating and price target lines read:

```
Rating: [MAINTAINED / RAISED / LOWERED] [RATING]
Price Target: $XXX (prior: $XXX) - [+/-]XX% upside
```

From these lines the adviser sees the result, the rating action and the new target at once.